**Stable revisions of an MCP extension**

A Stable revision is a published version of a Stable Model Context Protocol extension, keyed to a core protocol revision. SEP-3392 (created 2026-09-25) gives this example of a dated snapshot next to a draft directory:

```
specification/stable/<name>/2026-07-28/
specification/stable/<name>/draft/
```

Once published, a revision is immutable. There is one exception: editorial fixes that do not change the requirements on any implementation MAY be made to it at any time.